# Questions and Answers: Holdings and Gains in TRES Finance Reports

These answers describe what the Report Analysis Playbook tells Claude to do. The playbook belongs to the `tres-report-analyzer` skill in the TRES Finance plugin for Claude Code.

**Where does Claude get total portfolio value?**
In Asset Balances, Historical Balance Format and Asset Balances V2, it takes total portfolio fiat value and the top 10 holdings from the pivot tabs (By Asset, By Wallet, By Platform and so on). In Asset Balances - Archives (`ARCHIVED_BALANCES`), it reports total fiat value at the snapshot date and the top holdings.

**What does a zero balance with non-zero cost basis mean?**
In the three balance reports, it is a fully disposed asset that still shows in the ledger.

**What else is checked in their raw_data tab?**
Claude reports negative balances, tokens with Is Verified = False, entries priced at fiat value 0 despite a token amount above 0, and how many are Reconciled versus Not Reconciled.

**How are archived snapshots compared?**
Claude gives the date range of snapshots and compares the earliest with the latest to find which assets grew or declined most. It notes assets that appeared or disappeared between snapshots and counts discrepancies between Historical and Running balances.

**How do unrealized gains figure in?**
The balance reports call for total unrealized gains or losses. Cost Basis Roll Forward (`COST_BASIS_ROLL_FORWARD`) calls for the total change in unrealized gains across the period.

**What else does Cost Basis Roll Forward require?**
Claude sets opening total cost basis against closing, reports total realized gains and whether the roll-forward balances, ranks the top 5 assets by realized gains and the top 5 by realized losses, and flags any row whose check columns are non-zero.